**The `canUseTool` shadowing warning in the Claude Agent SDK for TypeScript**

`canUseTool`, the permission callback of the Claude Agent SDK for TypeScript, is shadowed by `allowedTools` and by `bypassPermissions`. Version 0.3.198 added a runtime warning for this situation. The warning appears when `canUseTool` is configured alongside either of those two, and it tells the developer that the configuration contains something that shadows the callback.